**Skipping most Claude Code prompts in a sandbox**

A sandboxed container or VM is the only place to run Claude Code with most permission prompts switched off. Even then some checks remain in Claude Desktop's Code tab: deleting a session and similar desktop actions can be halted, as can anything that no mode auto-approves, although archiving a session goes through. The desktop counterpart of `--dangerously-skip-permissions` is the mode named **Bypass permissions**, whose settings key is `bypassPermissions`.